**Quick sanity check before I run a cleanup script: if I remove a Slack channel from Claude Tag by mistake, can I set it up again and get everything back?**

No. Removal is permanent. When you remove a channel from Claude Tag, which is Claude working as a teammate in Slack, the channel's sessions and its memory are deleted, and there is no undo.

Check your cleanup script's list of channels before it runs against the Claude Tag API (beta, Claude Enterprise organizations only), and leave out any channel whose sessions or memory the team still wants. If all you need is different behavior in that channel, change its settings through the API and keep the channel in place.